`token_wo_version` is the companion to `token_wo`, a write-only secret argument of `anthropic_beta_vault_credential` in the Anthropic Terraform provider (beta). Changing `token_wo_version` makes Terraform send a new `token_wo` value to the API. The companion exists because Terraform never stores a write-only value in state or plans, can't detect when that value changes, and gets no secrets back from the API. Every write-only argument in the provider has a `_wo_version` companion that works the same way.